Selecting a bucket for Safety Cases alone, or for readable prompt and response copies (Transcripts) alone, isn't possible in Anthropic's Enterprise Frontier Safeguards, a beta feature. Splitting the two across separate buckets isn't possible either, since they land in a single customer-owned bucket. One workspace setting decides the destination for the pair, and its name is **Safety Case and Transcript storage**.